**Q: What's the official way to match a chat bubble I've already drawn locally with the event that comes back from a Claude Managed Agents session? My bubble has no server ID yet.**

No single method is prescribed, because linking an optimistic message (one rendered before the server confirms it) to the server-assigned `event.id` is application-specific. Two approaches are typical:

- Use the return value of `events.send()`, which is `client.beta.sessions.events.send()` in the TypeScript SDK.
- Use FIFO (first in, first out) ordering, pairing your pending messages with incoming events in the order they were sent.

Once a bubble is tied to an `event.id`, update it from `processed_at`. A `user.message` appears on the stream with `null` while queued and again with a timestamp once processed, and both sightings belong to the same bubble.